**Runbook: tuning alerts for a Compliance API pipeline**

Three alerts that teams might attach to a Claude Compliance API integration need different treatment. A *local session* runs on a user's machine, and a *remote session* runs in the cloud.

**Alert: "chat messages present, zero `claude_chat_viewed` activities."** Remove this rule as a data-loss detector. The `claude_*_viewed` activity types in the Activity Feed follow each app's loading pattern, so a period with messages and no view activities is not evidence of missing data on its own. A threshold on total activity volume has the same flaw, since volume is not a completeness check. Replace both rules with alerts on the steps that do establish completeness: the paginated traversal finishing with `has_more` set to `false`, and the overlap or reconciliation pass used with window polling (reading the feed in windows bounded by `created_at.gte` and `created_at.lt`).

**Alert: "503 Service Unavailable on local session transcript content."** Check the state of the organization's customer-managed encryption key. While that key cannot be used, requests for local transcript content return 503. Session metadata is still listed during that time, so a healthy listing job next to a failing content job fits this cause.

**Alert: "404 from the messages endpoint for a remote session."** Consider deletion. A remote session that has been deleted is no longer listed, and the messages endpoint answers 404 for it. A worker that queued the session from an earlier listing can therefore meet this response later. The Compliance API cannot return content that has already been deleted, so retrying the request does not recover the transcript.